**Restart Claude**

**Restart Claude** is the remedy when Claude stops replying in a Cowork project's chat. Open the project's settings, choose **Advanced**, and then choose **Restart** next to **Restart Claude**. Claude begins a new conversation and sees which steps it had already taken, so that it doesn't repeat them. The setting applies if your organization deploys Claude Desktop with its own model provider and has turned on the project coordinator.